Nothing useful appears in `error.details.error_code`. A developer at a moving-quotes startup sent an Admin API invite for a new admin and received a bare 400 with no code.

For a request about an admin in a Claude Console organization, that response points first at the credential and the sending address. An access token from signing in with the `ant` CLI works only for an admin, and only from an address on the list when IP allowlisting is on. A token from a federation rule never manages admins, even with the `org:admin` scope. An API key works only under the exception that an admin turns on, and a personal or service account key also needs an admin account linked.

When every condition is met and the 400 persists, the organization might not support managing admins through the API. The developer then tries the invite in the Claude Console.